Amendment-history, a skill in the commercial-legal plugin of Anthropic's claude-for-legal repository, exists because contracts accumulate amendments. Its skill file states the problem this way: "By the third amendment, nobody remembers what the original said or which version of a clause controls." The skill answers that problem by reading the base agreement and all amendments chronologically, then producing either a summary of changes or a trace of one provision.